A consultant who has inherited an old inventory system wants to know what she will get back if an agent investigates one of its features. In Anthropic's Feature Development Plugin, that agent is `code-explorer`, which analyzes existing features by tracing execution paths, and its output has five parts. It reports entry points with file:line references, a format such as `src/auth/AuthService.ts:45`. It gives a step-by-step execution flow. It names the key components and their responsibilities, offers architecture insights, and supplies a list of essential files to read. When the agent runs in Phase 2 of the `/feature-dev` workflow, Claude reads all the files identified there to build a deep understanding. She can also invoke the agent manually while exploring code.